**I assumed I could archive a Claude Managed Agents thread whenever I liked, but one subagent is still working and another is stuck waiting on a tool approval. Do I have to stop both first?**

Only the working one. In Claude Managed Agents (beta), an archive request succeeds only when the session thread, which is the thread one agent works in, is `idle`. A thread waiting on `requires_action` is counted as idle, so the one blocked on approval can be archived directly.

The running thread needs an interrupt before the archive call. In the Python SDK:

```python
client.beta.sessions.events.send(
    session.id,
    events=[{"type": "user.interrupt", "session_thread_id": thread.id}],
)
archived = client.beta.sessions.threads.archive(thread.id, session_id=session.id)
print(archived.status, archived.archived_at)
```

Keep `session_thread_id` in the event. Without it, `user.interrupt` hits every non-archived thread in the session, the primary thread included.